**Q: I'm new to Cowork. Where do I put our postmortem template so Claude actually uses it, and where does the draft end up?**

Use a working folder. Put three files into one folder: your customer-postmortem template, an export of the incident war room, and the ticket CSV. For example, a folder named `Support / Incidents / INC-4417` could hold `customer-postmortem-template.md`, `war-room-export.txt` and `tickets-2026-04-24.csv`.

Then give Claude access to that folder in the Claude desktop app. In Claude Cowork, Claude reads the template from the folder and writes the draft postmortem back into the same place. Create a project from the folder as well, so the template stays attached.